**Worked example: a stalled run and what to do about it**

A team uses Claude Managed Agents dynamic workflows (beta, header `managed-agents-2026-04-01`) to review contracts. The agent has started a workflow run, the server-side execution of a program that coordinates agents in session threads. Twice during the job, progress halts.

**First stall.** One thread's stream shows a `session.error` of type `model_overloaded_error` with `retry_status.type` equal to `retrying`. Nothing is needed: the server is retrying and the thread remains active. Had the value been `exhausted`, the thread would have failed. Later, another thread stops with a `session.error` whose message names a rate limit. This is the per-minute limit on all of the organization's sessions combined. The team waits a minute and asks the agent to continue. With async tools, the server would instead retry a tool call that met that limit.

**Second stall.** The session turns `idle` with `budget_reached`, and the run is paused. (With a tool call waiting, the reason would read `requires_action`.) Spending sits above the budget. Suppose 40 threads were working: each completed its in-flight model request, so up to 40 requests could land past the line. A run can have as many as 64 threads working at once, a number the API doesn't guarantee, and it creates no more until one finishes.

**Recovery.** The team raises the budget and the run resumes, because no interrupt had also paused it. If the session's usage had included a model without a list price, they would have had to remove the budget entirely.